**A friendly greeting that cancels the savings**

Omar's fitness-coaching app opens its system prompt with "You are coaching" plus the member's name, followed by the current time. He set up reuse of the prompt on the Claude API, but the bill has not dropped.

He has hit the most common way to break prompt caching, the feature that reuses an already-processed prefix. Anything dynamic in the system prompt or in a tool description, such as a timestamp, request ID or user name, makes the cache key different on every call. The prefix looks the same to a person, yet cache reads stay at zero.

In the Claude Cookbook's cost optimization guide (August 9, 2026), a `datetime.now()` stamp in the system prompt produced no cache hit: two calls on Opus each wrote 12,995 tokens, read none, and cost $0.1712 together. Omar should remove the name and time from the system prompt and send them in the user turn.